**Seeing 500 or 529 in Managed Agents logs**

Server-side failures from the beta Claude Managed Agents endpoints come in two documented forms, and the status number separates them. A 500 records an internal server error, and its inner `error.type` is `api_error`. A 529 records a temporary overload of the service, a condition to meet by retrying with backoff, and its inner `error.type` is `overloaded_error`. A dashboard that groups all 5xx responses together hides this difference.